A Flutter developer who needs to initialize, join or leave a session with the Zoom Video SDK will find those operations in `native_zoom_videosdk`, according to the Flutter module map in the partner-built Zoom plugin for Claude (GitHub repository anthropics/knowledge-work-plugins). When the developer needs the EventType constants instead, the map points to a second module, `native_zoom_videosdk_event_listener`. These two modules make up the whole of the map's "Core" group; helpers, models and enums appear under separate headings.